**`reuse` and protected files in Claude Approvals**

A `reuse` key that keeps people's approvals, such as one with a `seats` condition, carries a risk for protected files. Because the approval continues to count after a push, the pull request's author can collect an approval first, then edit a protected file, and merge that edit with no human reviewing it. The remedy is in the policy file, `.claude/approvals.yml`: add a rule for that file, which stops the earlier approval from counting.